Elena, a technical writer, had an agent draft several files during a session on Cloudflare and plans to come back for them tomorrow. She asks a colleague whether they will still be there.

She should not count on it. In the Cloudflare Worker self-hosted sandbox demo in anthropics/claude-quickstarts, the filesystem lives in the memory of the Durable Object that runs the session. It is a `Map<string, string>` that the `read`, `write`, `edit`, `glob` and `grep` tools operate on, and it is gone when the object is evicted. The demo's README therefore says to treat this variant "as a reference for the runner API, not as somewhere to keep work." Its purpose is to show how to use the lower-level `SessionToolRunner` with custom tools, so Elena's drafts belong somewhere else.